**Which lines get drawn on top of the data in a claude-tag-oncall volume graph?**

Two kinds of labelled line mark events and limits on the volume graph, which is the plugin's chart of one incident-affected metric over time. According to the claude-tag-oncall charts reference, the incident window is marked with labelled vertical lines, one at onset and one at each mitigation or deploy. The threshold is also drawn as a labelled line, expressed in the metric's own unit. That threshold can be the one the monitor uses, or it can be the target that the team holds the signal to.